Outside counsel's spreadsheet is back, and an acquirer's in-house lawyer sees dozens of contracts flagged for ownership-change language. The deal is an asset purchase, and she needs to know which flags matter.

The fourth step of the ai-tool-handoff skill in Anthropic's corporate-legal plugin, the judgment layer, addresses this. For each change-of-control provision that Luminance, Kira or a similar tool flagged, it asks whether this deal actually triggers it. Structure comes first, because a stock sale, an asset sale and a merger have different triggers. The contract's definition matters too: "change of control" may mean majority ownership, board control or something else. There may also be a carve-out for this type of transaction. The skill calls this the part the tool can't do, and the output goes to diligence findings in house format.